A chess-coaching site's developer tells a new teammate that their game-analysis agent "keeps nothing once it answers." The teammate points out that yesterday's analysis picked up exactly where it had paused, which suggests something is being kept.

The teammate has it right. The agent runs on Claude Managed Agents (beta), where sessions are stateful resources: conversation history, sandbox state, and outputs are stored server-side, and transcripts stay until deleted. For that reason Managed Agents is not currently eligible for Zero Data Retention (ZDR).

There is one exception: self-hosted Claude Managed Agents under Legacy ZDR. Self-hosted Managed Agents means running the whole service on your own infrastructure, so you store the history, sandbox state, and outputs yourself. It is a separate option from a self-hosted sandbox. On the hosted service, the team's control is deletion of sessions and uploaded files through the API.